A reader of the Claude Cookbook's November 24, 2025 tutorial on programmatic tool calling will find a beta turned on before any programmatic calling takes place. The baseline agent uses only traditional tool calling with `claude-sonnet-4-6`, yet its Python requests go through `client.beta.messages.create` and carry a `betas` list. That argument of the Anthropic Python SDK method is how the tutorial opts in:

```python
betas=["advanced-tool-use-2025-11-20"]
```

The one beta named in the list is `advanced-tool-use-2025-11-20`.